**I made a vault and added a credential, but how does a session know to use it?**

*Claude Managed Agents. Feels like I'm missing a link.*

The link is `vault_ids`, which you pass when creating the session. The full sequence, using the SDK's `client.beta` namespace:

1. Create the vault with `client.beta.vaults.create(...)`.
2. Add credentials with `client.beta.vaults.credentials.create(...)`. MCP credentials are keyed by MCP server URL, and environment-variable credentials by `secret_name`.
3. Reference the vault on session create:

```
vault_ids: ["vlt_..."]
```

From there Anthropic does the runtime work. It auto-refreshes OAuth tokens before they expire (the credential's `refresh` block enables this) and substitutes secrets at runtime, after requests leave the sandbox.